**Choosing a prefix for a Claude Code sandbox path**

To point the Claude Code sandbox at a folder inside the project, a developer writes `./output` in `.claude/settings.json`, which resolves to `<project-root>/output`; omitting the prefix has the same meaning. In user settings, that relative form is based at `~/.claude` instead. Home-directory paths begin with `~/`. Absolute paths begin with `/`, so `/tmp/build` stays `/tmp/build`, or with `//`. These prefix rules cover the `sandbox.filesystem` lists and `credentials.files`.